An auction house drafts lot descriptions with the Claude API and charts `anthropic-ratelimit-tokens-limit` over time. On the busiest cataloguing day the line suddenly drops, and the developer suspects that the organization was downgraded.

There is a simpler explanation to check first. The `anthropic-ratelimit-tokens-*` headers display values for the most restrictive limit currently in effect, so the limit they describe can change. If the workspace per-minute token limit has been exceeded, they contain that workspace limit's values. If workspace limits don't apply, they return the total tokens remaining, where total means input plus output tokens.

This holds for all three headers: `anthropic-ratelimit-tokens-limit` (most tokens allowed within any rate limit period), `anthropic-ratelimit-tokens-remaining` (tokens left, rounded to the nearest thousand) and `anthropic-ratelimit-tokens-reset` (RFC 3339 time of full replenishment). The `anthropic-workspace-id` response header shows which workspace the request counted against.